So far, a grant-writing assistant has had a single slow custom tool that compiles budget appendices. Now its developer wants to reach an outside service through the MCP connector in the same requests, and he wonders whether the loop can stay untouched. It is Anthropic's sample Python loop for async tools on the Claude Messages API, which answers slow calls with `status: "running"` and sends outcomes later.

The loop needs more code. The sample doesn't cover server tools, the MCP connector or programmatic tool calling. With any of the three, he has to add the cases for requests that include server tools. They matter when ending a call early too: if the last response has a server tool call or an MCP connector call with no result, those cases apply. The programs in the docs tutorial "Build an async tool loop" leave them out as well, in every language.